"Grant read broadly, write narrowly" is the recommended access pattern for Claude Tag, Claude working in a team's Slack channels. On day one, read-only connections across the tools your teams work in are a sound default. Write access comes through each team's access bundle, and only in the places where you want Claude Tag changing things. Revisit those write grants as Claude Tag earns trust.